A busy reviewer spots a removed argument in a pull request and considers saying nothing, since an automated check will probably flag it anyway.

That check is the `breaking-changes` CI job of the anthropics/terraform-provider-anthropic repository, implemented in `tools/tfcompat` and described in `tools/README.md`. It has Terraform validate, plan and plan to destroy the same configurations and state under two providers: one built from the base, which review treats as released, and one built from the head, the pull request's version. The job fails on anything the head treats worse.

REVIEW.md still tells reviewers to report a break even when the job should catch it too. He therefore files the blocking finding for the removed argument, and then says in it whether the `breaking-changes` job caught the break.